`recording.trashed` and `recording.deleted` are two distinct Zoom webhook events about removing a recording. According to the webhooks reference of the Zoom plugin, a partner-built Claude plugin in anthropics/knowledge-work-plugins, `recording.trashed` means that a recording was moved to the trash. The event `recording.deleted` goes further and means that the recording was permanently deleted.